# General Formatting Conventions in the 3-Statement-Model Skill

The 3-statement-model skill belongs to the model-builder agent plugin in Anthropic's GitHub repository anthropics/financial-services. Its file `references/formatting.md` sets visual standards for a spreadsheet model that holds an income statement, a balance sheet and a cash flow statement. The general conventions cover color, numbers, borders and bold type.

**Font color** tells a reader what kind of cell is in view. A hard-coded input, meaning a value typed in directly, is blue. A formula is black, and a link to another sheet is green. Check cells turn red when there is an error and green when they balance.

**Numbers** follow fixed patterns. Negative values appear in parentheses, never with a minus sign. Large currency figures carry no decimals, while per-share figures carry 2 decimals. Percentages are shown to 1 decimal place. Headers are bold with a bottom border, and a units row directly below them states the unit of each figure ($ millions, %, etc.).

**Borders** separate the parts of a sheet. A thin vertical border divides historical columns from projected ones. Subtotals take a single bottom border and grand totals take a double bottom border. A thick bottom border follows section totals such as Total Assets.

**Bold type** marks aggregation. The numerical values of every total and subtotal row must be bold so that aggregated figures stand apart from individual line items. The file names specific bold rows for each statement but states that its list is non-exhaustive, so any row that represents a total, subtotal or summary calculation anywhere in the model is bold as well.